**Q: On our Macs I was planning a base Claude Desktop profile plus small add-on profiles for each team. Good idea?**

Go with a single profile per Mac instead. On macOS, each Mac should get one machine profile for Claude Desktop, meaning a profile that the MDM installs for the whole computer, and it should contain every key. To give teams different settings, you have two routes. One is to build a complete machine profile per team and scope each to a device group. The other is to serve per-user configuration from a bootstrap server, in which case the MDM profile carries only the bootstrap keys.